**I'm on Claude Code v2.1.300 through Bedrock and want auto mode with Sonnet 4.6. Is my version new enough?**

It isn't. On Amazon Bedrock, auto mode with Sonnet 4.6 needs Claude Code v2.1.328 or later, so you have to upgrade first. Opus 4.6 has the same v2.1.328 minimum. Haiku 5.5 has a lower one, v2.1.293, which your v2.1.300 install already meets.

Bedrock isn't alone in this. Google Cloud (Google managed), which is part of Google Cloud's Agent Platform, formerly Vertex AI, applies identical version requirements, and so does Microsoft Foundry. On all three providers auto mode is available, with the minimum Claude Code version depending on the model you choose.